An IT administrator at a publishing house got a message from the rights department. They had heard that the AI helper inside Word could now respond to an agent's edits on a contract and show its changes as a list, and they wanted to know whether their subscription included it.

The feature is the editing and redlining experience Anthropic announced on December 16, 2026. Redlining here means making edits as tracked changes that a person later accepts or rejects. It is available in the Claude for Word add-in on four plans: Pro, Max, Team, and Enterprise. The administrator checked the company's plan, found it was Team, and replied that the rights staff could use it through the Claude for Word add-in, where Claude's edits to a counterparty's markup come back in tracked changes mode and are listed in one place.